The stretch goal in Lesson 8 of Claude Academy's AI Fluency for K-12 Educators course is to share one's AI values with a colleague. The purpose is comparison and not approval. The educator looks at where the two value sets differ and considers what those differences reveal about how context and role shape values.